Kwame sells guided hiking trips. Several customers have told him they planned their holidays by talking with OpenAI's chatbot, and he wants his trips advertised inside those conversations.

The AdWhispr Ads & Marketing Agent plugin in the Claude marketplace includes `chatgpt-ads` for this goal. According to its listing, the item launches and manages ChatGPT ads, also called OpenAI Ads, from chat. The listing specifies both the format and the targeting: these are "chat-card ads with context-hint targeting inside ChatGPT." It is meant for cases such as a user who wants to advertise on ChatGPT or run OpenAI ads, which describes Kwame's request. ChatGPT Ads is also one of the account types that the plugin connects, so he would work with his own account there, using `chatgpt-ads` first to launch the ads and then to manage them.